Ingrid writes technical reports on battery materials and often has her coding assistant look things up online. She wants to decide for herself which model carries out those lookups and condenses what they find.

The control she needs is an environment variable, `CLAUDE_CODE_WEB_SEARCH_MODEL`, which Claude Code added in version 2.1.349. An environment variable is a named value that a program reads from the environment it runs in. This one chooses the model for two jobs: running web searches and summarizing the results of those searches. Ingrid sets `CLAUDE_CODE_WEB_SEARCH_MODEL` to the model she prefers and starts Claude Code. Since the variable first appeared in 2.1.349, she should confirm that her installation has reached that release before relying on it.